**Q: Building a client-side duplicate check for Claude Tag domain entries in Go. Which fields count, and should I compare the lists in order?**

Compare `Match` and `Action`, and ignore list order. The Claude Tag API, a beta for Claude Enterprise organizations only, treats two domain entries in one Bundle as duplicates when both fields are the same. The order of the lists inside `Match` doesn't matter, so an entry naming the same hosts in a different sequence still fails with `domain_already_exists` (status `409`).

The field names vary by SDK language. They are `Match` and `Action` in Go and C#, the match field is `request_match` in Rust, and the API's own names are `match` and `action`. When a duplicate gets through your check, `error.details.domain_id` gives the ID of the existing entry.